**Design note: batching operator changes between turns in the Claude Messages API**

Our harness queues operator changes and emits them as mid-conversation system messages, meaning `role: "system"` entries appended to `messages` on a supported model. The queue holds three kinds of change: text instructions, tool changes (beta, expressed as `tool_addition` or `tool_removal` blocks), and effort changes.

**Effort changes are the most flexible.** An effort-only message has empty content and does nothing except set the effort level. It renders nothing where it sits. The API lets it be the first entry or follow any turn, provided it goes after everything already sent. The harness therefore appends it and never inserts it into earlier history.

**Batching removes that flexibility.** Adjacent `system` messages are judged together. Once a single member carries content, the stricter rules cover the entire group. Consider two sequences after a plain assistant reply:

- assistant, system (effort only): allowed.
- assistant, system (effort only), system (text): rejected, because the group carries content and a plain assistant reply is not a valid predecessor.

The effort-only message cannot act as a spacer. The harness holds a mixed batch until a `user` turn has been appended, then emits the batch after it.

**Paused turns need a split.** An `assistant` turn that ends in a server tool result is paused. Text instructions can be sent directly after it, but tool additions and removals cannot. The harness may release queued text at that point. It keeps tool changes in the queue, resumes the turn, and sends them in the next `system` message.